Three tickets sit in the backlog of a home-brewing advice app. One says that the team discovers rate limit and spending trouble only after it happens. Another asks for short questions and long brewing logs to go to different Claude models. The third wants the standard prompt trimmed to a fixed length.

All three share one missing piece: the size of a request before it goes out. Token counting on Claude Platform supplies it through the `messages/count_tokens` method, which takes the inputs for creating a message and returns the total input tokens. With that number the app can:

* manage rate limits and costs proactively, by checking a request's size first
* make a model routing decision, by comparing the count with a cutoff the team picks
* optimize a prompt to a specific length, by editing and counting again

Counts are estimates and might differ slightly from what the created message uses.